**Q: Our Zoom web embed loads `ZoomMtg` from the CDN, but a teammate wants to add some `ZoomMtgEmbedded` calls. I assumed they're interchangeable pieces of one API. Are they?**

They belong to two separate integration modes, and they should not be combined. The Meeting SDK preflight runbook in the partner-built Zoom plugin (in Anthropic's knowledge-work-plugins repository) lists the two web modes of the Zoom Meeting SDK as Web Client View, which uses the CDN/global `ZoomMtg`, and Web Component View, which uses `ZoomMtgEmbedded` from npm.

Confirming which mode an app uses is the first step of that runbook, and its instruction is direct: "Do not mix APIs between modes." A mode mismatch also appears in the runbook as one thing to check when the meeting UI comes up black or blank.